A real-estate analytics firm has an agent that writes neighborhood market reports. One-paragraph summaries work, and full-length reports fail. The server is configured to receive each answer whole, through a relay service with a proxy in the path. As a workaround, the developer has been splitting reports into small requests by hand.

The firm runs self-hosted Claude Managed Agents with the `gateway` provider and its `streaming` setting off. When only long replies fail and replies don't stream, the fix lies in the read timeouts. Raise them on the model gateway (the relay) and on its proxies to match the server's `limits.model_call_timeout`, which is 20 minutes by default.

Confirm the streaming state before making this change, because streamed replies have a different fix: turning off gateway buffering. Streaming is off by default for the `bedrock-invoke` and `vertex-raw-predict` formats.